**Good answers at too high a price, or weak answers**

When a Claude workload gives good answers at too high a price, stay on the current model and test a lower effort level. When answers are weak, the step depends on history. A developer who had reduced effort should put it back. One who hadn't should move up one tier, for example from Claude Sonnet 5.5 to Claude Opus 5.5, and run the new model at its default effort.